**I assumed the Client secret helper script could take a macOS override under "Per operating system," like the headers script does. How do I cover both Macs and Windows PCs?**

That override isn't how this field works. In the Enterprise Admin Console for Claude Desktop 3P, **Client secret helper script** points to the script that supplies an MCP server's confidential OAuth client secret, and an MCP server entry holds just one path for it.

For a fleet of macOS and Windows devices, add one entry for each operating system, each with that system's script path. The Windows entry needs a full path with its drive letter, in a folder under `C:\Program Files`.